**I'm writing a strict switch over every `error_code` the Claude Enterprise Plugins API returns, and throwing on anything else. Is the list of codes fixed?**

It is not fixed. Beyond today's values of `error.details.error_code`, such as `plugin_name_taken` or `scan_pending`, new codes might be added. A default branch that crashes on an unfamiliar string could break your client later.

Make the default branch fall back to the response's HTTP status. An unrecognized code on a 400 gets your usual invalid-input handling, and an unrecognized code on a 409 gets your usual conflict handling. The code exists to separate several causes that share one status, so the status still guides you when the code is new.